**How do I add people to a workspace, or take them off it, with the Claude API?**

Use the workspace member endpoints in the Claude API beta reference. Two act on a workspace's member list, and three act on one member identified by user ID:

```
GET    /v1/organizations/workspaces/{workspace_id}/members
POST   /v1/organizations/workspaces/{workspace_id}/members
GET    /v1/organizations/workspaces/{workspace_id}/members/{user_id}
POST   /v1/organizations/workspaces/{workspace_id}/members/{user_id}
DELETE /v1/organizations/workspaces/{workspace_id}/members/{user_id}
```

Adding someone is Create Workspace Member, the `POST` on the `/members` path. Taking someone off is Delete Workspace Member, the `DELETE` on the path with `{user_id}`. The remaining three are List Workspace Members, Get Workspace Member and Update Workspace Member, where the update is a `POST` to the single member's path.